**How to connect TestChimp MCP to Claude**

TestChimp MCP is offered in the Claude marketplace as a QA platform for coding agents, meant for people who want to plan, write, run and maintain tests from Claude. These steps cover getting connected.

1. Open the listing at claude.com/marketplace/plugins/testchimp-mcp and select "Add to Claude," which opens in a new tab.
2. Sign in. Authentication for TestChimp MCP is done through OAuth.
3. On the consent page, choose the TestChimp project to connect. Because the project is selected there, you have no API keys to copy.
4. Consider using the TestChimp Claude Code plugin alongside it. The listing says TestChimp MCP works best with that plugin.

One hosting detail is stated in the listing: the data is hosted in the US.

The listing also names the tools that come with TestChimp MCP, and some of them reach beyond test files. Four have "bot" in their names: `ack-bot-events`, `get-bot-compat`, `get-bot-credentials` and `get-bot-profile`. Two concern meetings: `get-meeting-set` and `get-meeting-transcript`. Others in the list are `approve-agentwatch-pairing`, `get-manual-session-details`, `get-batch-view-url` and `get-last-run-workflow-detail`. These appear under the listing's Tools heading together with the rest of the TestChimp MCP tools.